A reviewer at a design meeting hears that every shortlisted protein passed an agreement test across several predictors. She then learns that the same test was how the shortlist was chosen, and she asks whether the pass still means anything as verification.

Binder-gauntlet, the miniprotein binder skill in Anthropic's `life-sciences` repository, covers this case in `references/honest-limits.md`. The caveat is conditional: it applies if a consensus rule was used to select designs. In that case the dossier wording is: "Because this rule was used for selection, it is part of the objective for the final set and no longer an independent check."

Designs in the final set were picked because they satisfied the rule, so their satisfying it cannot be counted again as outside confirmation. The reviewer is right to treat the rule as a selection criterion for that shortlist.